A developer working in Claude Code, Cursor or another AI agent who wants to get an app online may need somewhere to host it, a database, a place for files and a way to send transactional email. One Claude marketplace plugin claims to cover all four needs together, with Postgres as the database it provides. That plugin is CMO Studio, and the claim comes from its own marketplace listing.